**A deletion that the feed does not spell out**

An Activity Feed entry can show that an action took place without revealing that a comment was lost with it. The lost comment may be one that the member never saw, and it cannot be restored. The same action ends an attestation that is in effect and may leave no way to attest on the control afterward. That action is **Clear attestation** on the Security posture page in claude.ai.